Nine columns describe each Zoom meeting in the CSV meant for business intelligence tools: `id`, `uuid`, `topic`, `start_time`, `end_time`, `duration_minutes`, `participants_count`, `host_email` and `has_recording`. Two of them differ from the report data. The duration field is renamed, and the recording flag becomes a word.

```javascript
duration_minutes: m.duration,
has_recording: m.has_recording ? 'yes' : 'no'
```

This flattening step, which maps `meetings` into an array called `flatMeetings`, belongs to the `exportMeetingsToCSV` example in the Usage Reporting & Analytics guide of the Zoom plugin for Claude.